**Troubleshooting: an MCP request fails with error `-32001`**

*Applies to* the Model Context Protocol (MCP) Streamable HTTP transport as designed in SEP-2243, a proposal created 2026-02-04 that mirrors JSON-RPC body fields into HTTP headers. The SEP is Final and kept as a historical record. Consult the current MCP specification for authoritative requirements.

**Symptom.** The server returns HTTP `400 Bad Request` with a body of this form:

```json
{
  "jsonrpc": "2.0",
  "id": 1,
  "error": {
    "code": -32001,
    "message": "Header mismatch: Mcp-Name header value 'foo' does not match body value 'bar'"
  }
}
```

**Meaning.** Code `-32001` is `HeaderMismatch`, from JSON-RPC's implementation-defined server error range (`-32000` to `-32099`). A server must send it when headers and body disagree, or when required headers are absent or malformed.

**Causes to check.**

- *A mismatch.* A header holds a different value than the body, as with `foo` and `bar` above.
- *A missing standard header.* Confirm that `Mcp-Method` was sent, and `Mcp-Name` too for `tools/call`, `resources/read` and `prompts/get`.
- *Undecodable Base64.* A value wrapped as `=?base64?...?=` has to decode.
- *Invalid characters.* A raw line feed or non-ASCII character in a header value is a failure.

**Custom headers.** A tool can mark a property in its `inputSchema` with `x-mcp-header`, which makes the client mirror that argument as `Mcp-Param-{Name}`. If the value is in the body and the header is not, the client is non-conforming and the server MUST reject the request with the same `400` status and `-32001` code.

**What is not a fault.** When a marked argument is `null`, or does not appear in the arguments at all, the client MUST leave the header out and the server MUST NOT expect it. A server that rejects such a call for lacking the header is the side breaking the rule.